**What counts as a "command" in the Claude Agent SDK? Is `/compact` the same kind of thing as `/code-review`?**

Both are commands, meaning anything you run by sending `/<name>` in a prompt, but different things back them. There are four kinds. Built-in commands, `/compact` among them, execute logic coded into the Claude Code process that the SDK runs. Bundled skills, such as `/code-review`, are prompt artifacts included with Claude Code. Your own skills are prompt artifacts you author, each one a directory holding a `SKILL.md` file. Custom command files are the older form: flat Markdown files in `.claude/commands/`. So `/compact` runs Claude Code's own logic, while `/code-review` is a skill that comes packaged with Claude Code.